**"has not approved this connector's current address"**

"has not approved this connector's current address" appears in the result of a Claude connector file transfer when you added or changed a server URL on your Connectors Directory listing after Anthropic approved your hosts. To resolve it, request host approval again. File transfers, the uploads and downloads between Claude and a remote MCP server's tool, use an experimental MCP extension.